Asking the human teacher a question, checking for replies and adding details to an existing request are tasks that a learner can take up in AI School by MakeBox, a Claude marketplace plugin. One component is meant for these cases. It can prepare a request to the school's teacher, open it, follow it up and close it, and the plugin's listing calls it mentor-requests.